**Q: I've built computer use agents for a while. My understanding is that Claude Opus 5.5 needs a particular toolset version, at least on some platforms. True?**

True. On the Claude API and on Google Cloud, computer use with Claude Opus 5.5 needs the toolset named `computer_toolset_20260801`. Anthropic ties this requirement to those two platforms specifically, although Opus 5.5 is also offered on Amazon Bedrock, Claude Platform on AWS, and Microsoft Foundry. When you move a computer use agent to Opus 5.5 on the Claude API or Google Cloud, confirm that it uses `computer_toolset_20260801`, spelled exactly that way.